Two founders compare their products. One has a fitness app whose users ask a help bot about billing and workouts. The other runs a gateway that resells Claude API access to independent developers. Both wonder whether one outside user's behavior could affect their whole account.

Both products are examples of the traffic that user profiles on the Claude API address: a support chatbot that an app's users talk to, and API access resold to developers, such as through a gateway. In each case the outside users are end customers, and their requests arrive under the founder's organization.

Each founder creates a user profile per end customer and sends its ID with every request made for that customer. Anthropic can then tell the customers' traffic apart, and a restriction or a ban can apply to one user profile instead of the whole organization.